**Weakness analysis after debate practice with Claude**

A weakness analysis is a follow-up request made to Claude after a debate practice session. The person asks Claude to review their responses and, for each weak point it identified, explain four things: why the point was weak, which assumption behind it was flawed, how a skilled debater would have exploited the gap, and what a stronger version of the response would be.